**I thought roles and fact-checking rules for Claude had to live in a system prompt. Can they sit alongside the document instead?**

They can. Anthropic's example prompts for reducing hallucinations keep everything in the user message. Two of them open by assigning a role ("As our M&A advisor", "As our Data Protection Officer"). The material is inserted through a variable inside tags, such as `<policy>{{POLICY}}</policy>` or `<documents>{{DOCUMENTS}}</documents>`, and the grounding or verification instructions come after it:

```text
As our M&A advisor, analyze this report on the potential acquisition of AcmeCo by ExampleCorp.

<report>
{{REPORT}}
</report>

Focus on financial projections, integration risks, and regulatory hurdles. If you're unsure about any aspect or if the report lacks necessary information, say "I don't have enough information to confidently assess this."
```

The order here is role and task, tagged document, then instructions. Validate critical output regardless, since hallucinations remain possible.